Cutting off one Azure workload from the Claude API should leave the others running. Imagine two services, each with its own managed identity in Microsoft Entra ID, that exchange tokens through Workload Identity Federation. If they shared a rule, disabling it would stop both. To be able to revoke them individually, give every managed identity a dedicated Anthropic federation rule.